**My `except ResultError` block never runs**

Python Agent SDK. I handle `ProcessError` first and `ResultError` second, because I assumed they were unrelated exceptions. Every error result lands in the first handler. Is this a bug?

**Answer:** No, the two are related: `ResultError` is a subclass of `ProcessError`. Python uses the first `except` clause that matches, so your `ProcessError` handler takes every `ResultError` before the second clause is reached. Swap the order so that the subclass comes first. The message of a `ResultError` carries the error text, so printing the exception shows what went wrong. `ResultError` requires Python Agent SDK 0.2.140 or later.

```python
import asyncio
from claude_agent_sdk import query, ProcessError, ResultError

async def main():
    try:
        async for message in query(prompt="Hello"):
            print(message)
    except ResultError as e:
        print(f"Error result: {e}")
    except ProcessError as e:
        print(f"Process failed with exit code: {e.exit_code}")

asyncio.run(main())
```